**How big is the surface I'd be implementing for Claude's browser use tool, and how do I read a call like this one?**

```json
{
  "type": "tool_use",
  "id": "toolu_01D7FLrfh4GYq7yT1ULFeyMV",
  "name": "zoom",
  "toolset_name": "browser",
  "input": { "region": [0, 0, 400, 300] }
}
```

The `browser_toolset_20260801` entry declares 31 member tools, the individual actions such as `zoom`, `navigate`, and `left_click`. Of those, 27 are on by default and four are optional. A call's `input` is made up of exactly the parameters defined for that member; for `zoom`, those are `region` and an optional `tab_id`.

Your example leaves `tab_id` out, so run the zoom against the active tab. That default holds for every member where `tab_id` is optional.